**Q: My understanding is that I can run a first-pass review with privilege-log-review freely, and the confirmation step only matters when we serve. Correct?**

Correct, with one addition: designation is gated too. The privilege-log-review skill in Anthropic's claude-for-legal litigation-legal plugin does not require this gate for first-pass review, sorting and flagging. It applies before the log is served on the opposing party, and before documents are withheld or produced under a protective-order designation such as Confidential, Highly Confidential or AEO. At that point the skill tells Claude to read the user's role under `## Who's using this` in `~/.claude/plugins/config/claude-for-legal/litigation-legal/CLAUDE.md`, and not to treat the log as service-ready without an explicit yes.